**Is there a ready-made, garden-style look for slides somewhere in Anthropic's skills repo?**

Yes. Anthropic's anthropics/skills repository on GitHub includes a skill called theme-factory, and one of its themes is Botanical Garden. Skills are folders of instructions, scripts and resources that Claude loads dynamically to do better on specialized tasks. The theme is defined in this file:

```
skills/theme-factory/themes/botanical-garden.md
```

The file describes Botanical Garden as "A fresh and organic theme featuring vibrant garden-inspired colors for lively presentations." It sets out a color palette, typography for headers and body text, and a list of the uses that the theme suits best.